When a developer can't say exactly which tasks an application on the Claude API will receive, the system needs to adapt more than a workflow (a series of Claude calls fixed in advance) does. The alternative is to hand Claude some basic tools and leave it to work out a plan for applying them to whatever task arrives. This architectural approach is called an agent.